**Field guide: Claude Enterprise Admin API results that look final and are not**

Some responses in a Claude Enterprise (claude.ai) organization seem to close a task when a further step remains. Each entry gives the signal and the follow-up.

**A permissions page shorter than `limit`.** Consider this Python SDK call for a custom role:

```python
client = anthropic.Anthropic()

for permission in client.beta.organization.rbac_roles.permissions.list(
    "rbac_role_01CdEfGhIjKlMnOpQrStUv", limit=20
):
    print(permission.action)
```

The endpoint drops rows for features the organization doesn't have enabled, so a page may contain, say, 12 rows with `has_more` still `true`. Judge completion by `has_more`, not by the row count.

**A hit on an email lookup.** Member search by email accepts variants of the same address. Check that the returned member is the right person before passing the `id` to `POST /v1/organizations/users/{user_id}/sign_out`, the beta endpoint that signs a member out everywhere.

**A 503 from the sign-out endpoint.** Resend the request, and keep resending until the status is 200. A 400 with `cannot_sign_out_primary_owner` is a different outcome: it points to the rules on who can't be signed out.

**A 200 from the sign-out endpoint.** After a lost device, one success may not be enough. Look in the audit log export or the Activity Feed for a sign-in after the first request. Two conditions call for a repeat after 5 minutes: such a sign-in exists, or the person was signing in to an app such as Claude Code. If the request can't be sent, use the **Sign out everywhere** action in claude.ai organization settings again. Warn the member first, because any session they have started in the meantime is signed out too.